**How the built-in coach turns itself on**

A developer asked to build an in-tool tutor for colleagues wanted to know how another company got theirs to appear without learners launching anything. PwC partner Ussama Baggili explained the wiring of PwC's coach plugin for Claude Code in Anthropic's customer Q&A. The plugin is connected to a project distribution, the project that trainees receive. That project contains a `CLAUDE.md` file, and the file points to a coaching workflow for Claude. The coaching is triggered when a session starts, and the user sees it on their first interaction. From there it walks the trainee through the steps up to "here's your first prompt." The chain, as Baggili described it, runs from the distributed project to its `CLAUDE.md` to the coaching workflow.